Uploaded files are missing from the exported content of a Claude Data dashboard or a Claude Motion film, although traces of them can appear: an individual record may carry an uploaded file's address, and it may also contain a small image, font or sound. This applies to the JSON-per-line content file in the ZIP archive that the Compliance API's Download Code Artifact Content endpoint returns for `claude_dashboards` and `claude_motion` Artifacts. That file is `files/_data.jsonl`.